**Q: My policy-starter draft has `[review]` tags all through the text and also questions at the end of each section. I've been treating them as two separate kinds of to-do. Am I right?**

Yes, they are meant to be distinct. The policy-starter skill in Anthropic's ai-governance-legal plugin has Claude end each section of the draft AI usage policy with 2-3 open questions, which are decisions the attorney needs to make before that section is ready. The skill describes these as the "we don't have a position here yet" items. Inline `[review]` flags are the "fill in the specifics" items, such as a list of tools, a number or a contact's name inside a rule that has already been drafted.